**A job ID serves two purposes in async tools**

A job ID, or another value that identifies the work, belongs in the `content` of a running result on the Claude Messages API. Claude needs it whenever another of the application's tools accepts one, such as a tool that cancels the work. When several calls run at once, the ID should also be repeated in each late result, which can help a model such as `claude-opus-5-6` tell which call the output belongs to.

```json
{ "type": "tool_result", "tool_use_id": "toolu_03", "content": "Job job_88 finished: 120 rows imported." }
```